**Managed Agents session went idle with `end_turn`, but the agent clearly didn't finish**

My listener only compares `stop_reason.type` with `"refusal"`. Could it be missing refused turns?

**Answer:** It could. In Claude Managed Agents, where streaming refusals are in beta on the Claude API and Claude Platform on AWS, a refused turn ends with a `session.status_idle` event in the session's stream, and the session goes idle. On such a turn, `stop_reason.type` can be `"end_turn"`. Inspect both fields on that event, and count the turn as refused when either `stop_details.type` or `stop_reason.type` is `"refusal"`. Guard against nulls: `stop_details` is `null` on any turn that wasn't refused, and it can be `null` on a refused turn as well.